`"type": "limited"` and `"type": "unrestricted"` are the two `networking` modes for an `environment_variable` vault credential in Claude Managed Agents (beta), whose real secret is substituted into outbound requests. The limited mode takes an `allowed_hosts` array naming the hosts that the secret can be substituted for:

```python
"networking": {
    "type": "limited",
    "allowed_hosts": ["api.notion.com"],
}
```

The unrestricted mode is meant for callers whose domains can't be enumerated in advance. Limiting domains is strongly recommended for security, because it stops the key from ever being shared with unauthorized hosts.